**Q: My app builds prompts by combining what the user typed with text pulled in from elsewhere. Can the TypeScript Agent SDK deliver that text exactly as I wrote it?**

Turn on `verbatimPrompts`, which is `false` by default and is meant for prompt text that includes content the end user didn't type. It delivers every prompt as written by sending each user message with `client_composed: true`.

```typescript
import { query } from "@anthropic-ai/claude-agent-sdk";

const result = query({
  prompt: composedPrompt,
  options: { verbatimPrompts: true },
});
```

If only some turns need this, leave the option off and set `client_composed` on individual streamed messages. You need TypeScript Agent SDK v0.3.280 or later and Claude Code v2.1.248 or later; the Claude Code version bundled with those SDK versions already meets the second requirement.